**Subagents in the Claude Agent SDK: what they are and what they save**

An application built on the Claude Agent SDK runs a main agent. That agent can spawn subagents, which are separate agent instances that each take on a focused subtask. Developers use them for three purposes: keeping context isolated, running several analyses in parallel, and applying specialized instructions without making the main agent's prompt longer. This passage covers the first two.

*Context isolation.* Every subagent has a conversation of its own. The conversation begins fresh, with one exception: a subagent that is a fork does not start fresh. In both cases the boundary with the parent agent is the same. The tool calls a subagent makes along the way, and the results of those calls, remain inside the subagent. The parent gets back only the subagent's final message.

Consider a subagent named `research-assistant` that is asked to look through a codebase. It may open dozens of files, and none of their content piles up in the main conversation. What reaches the parent is a concise summary, not a copy of each file that was read.

*Parallelization.* Several subagents can be active at once. When subtasks are independent of each other, the total time is that of the slowest one, not the sum of all of them. A code review shows the effect: `style-checker`, `security-scanner` and `test-coverage` subagents can work simultaneously instead of one after another. Suppose, for illustration, that the three take one, two and three minutes. In sequence the review would last six minutes, and run concurrently it would last three.